At a software company, developers and operations staff are already covered by the firm's agent security tool, Geordie AI, when they use Claude Code and Claude Cowork. The chief information security officer still lacks one picture of everything else people do in Claude Enterprise. The Claude Compliance API integration from Geordie, an agentic security and governance platform, extends its existing coverage of the Claude suite across the full Claude Enterprise deployment surface. Security and compliance teams get a single, coherent view of every Claude use case and activity across the enterprise, along with the controls to govern it.

Enabling the Compliance API is reserved for the organization's Primary Owner, who finds it under Organization settings > API. Once an access key has been created on that page, the team uses the Geordie AI setup guide to connect.